**Anthropic's BAA and Claude Desktop on Claude Platform on AWS**

Anthropic's BAA (Business Associate Agreement) does not cover Claude Desktop on Claude Platform on AWS, the Claude API that Anthropic operates and bills through an AWS account. It also does not cover Claude Models on Google Cloud (Anthropic managed). Enabling HIPAA readiness does not change this for either provider. PHI (protected health information) must therefore be kept out of sessions that use them.